The `max_tokens` limit on Claude Opus 5.6 must leave room for thinking, which counts toward it whether or not the thinking content is returned. Java and PHP spell the field `maxTokens`, while C# and Go use `MaxTokens`. Recommended values depend on the work:

- For agentic coding, set 128,000 tokens, the model's maximum.
- For other work at `xhigh` or `max` effort (the top levels of the token-spending parameter), start at 64,000.

Requests with limits this large should stream the response.